**A roster is current, the feed is historical**

If a member who was in yesterday's listing is gone today, removal from the organization can explain it, since the Claude Compliance API drops removed users at once. Their `user_...` ID stays useful, because past activity under it remains queryable through the Activity Feed for the whole retention window. The endpoint that reflects active membership only, and therefore omits such people, is List organization users.